**Code review: shipping a lint hook through a force-enabled Claude Code plugin**

The change adds this to `managed-settings.json`:

```json
{
  "allowManagedHooksOnly": true
}
```

It also force-enables the team's lint plugin through the managed `enabledPlugins` setting. The plugin comes from a remote marketplace and uses Node.js packages.

**Comment 1, plugin ID.** Confirm the entry uses the full `plugin@marketplace` ID of our marketplace. Claude Code matches on the whole ID, so an identically named plugin from a different marketplace stays blocked, which is what lets us distribute vetted hooks and block the rest. If the plugin contains a mod (code that registers hooks), that mod loads only when it counts as our organization's.

**Comment 2, editability.** The description says developers cannot alter the hook. That is incorrect for this setup. Remote-marketplace plugins run from a copy in each developer's `~/.claude/plugins` directory, and developers can edit hooks there.

**Comment 3, suggested fix.** To keep the hook in the plugin, deploy the marketplace on every machine to a directory that only an administrator can write to, including its parents. Give that directory's absolute path in the managed `extraKnownMarketplaces` setting, and list the plugin in the marketplace by relative path so Claude Code runs it in place.

**Comment 4, follow-on work.** After that move, we install the Node.js packages ourselves in the plugin's folder within the marketplace directory. If we also use `strictKnownMarketplaces`, the directory has to be on that list or Claude Code refuses to register the marketplace.

**Comment 5, command sources.** Force-enabling does not rescue a plugin with a `command` source. Under this key, terminal sessions disable those plugins unless `disableCommandPluginSources` is explicitly `false`.